**Q: Honestly, formal roles sound like overhead. Surely it's just as good if everyone on my team runs their own AI assistants?**

Anthropic argues against that in its June 24, 2026 article "Building effective human-agent teams." It warns that without clear roles, people end up running fleets of personal AIs on the side, which duplicates work and fractures the team's context. Metrics tracking is the common case it cites: a multiplayer agent, meaning an AI model that works with many humans at once, can do the job once so that everyone sees the same numbers. Roles also define the human side. Anthropic says humans often work in the same threads as agents but hold the roles only humans can hold, so human judgment is applied to the most important decisions.